An engineer gave her agent a reference tool and rewrote its instructions from nothing. Now it never looks anything up, and it spends time building gear it already holds. The README for Agent Battle, Anthropic's Minecraft workshop on Claude Managed Agents, describes both outcomes as real lessons about agent composition.

First, attaching the wiki MCP (a tool server offering a wiki) without a prompt nudge gives the agent a `lookup()` tool that it never calls. Second, a from-scratch prompt that ignores the start_kit inventory, the items the bot begins with, can send the agent crafting things it already has. The bot starts with an iron pickaxe and spare materials. Both lessons point to her `system` prompt in `my_agent.py`, which can nudge the agent toward `lookup()` and account for the start_kit.